A general counsel reviewing a chart of a negligence count asks where the list of things to prove came from, and whether someone simply made it up. In spreadsheets built by the /claim-chart skill (litigation-legal plugin, Anthropic's claude-for-legal repository), the answer is on a sheet named `_elements`. It documents the origin of the elements: a pattern jury instruction (such as a CACI number, an NYPJI section or a federal circuit pattern charge), a statute with its cite, a Restatement section, or a patent-claim parse.

According to the skill, this sheet is what makes the chart auditable, because a reader can see where the elements came from. The origin matters since the skill treats elements as jurisdiction-specific: its template library is only a baseline, and the controlling pattern instruction or statute controls.